The path `/v1/compliance/apps/projects/documents/{document_id}` is where the Claude Compliance API handles project documents. A GET there retrieves a document's content and detailed information. Appending `/metadata` to the GET returns the document's metadata without the content body. A DELETE on the path removes the document for compliance purposes.

```
GET /v1/compliance/apps/projects/documents/{document_id}
GET /v1/compliance/apps/projects/documents/{document_id}/metadata
DELETE /v1/compliance/apps/projects/documents/{document_id}
```